The waiting loop in a podcast app's show-notes generator never exits. Its Ruby developer submitted a bulk set of requests to Claude, and days later the script is still sleeping on this line:

```ruby
sleep 60 until client.messages.batches.retrieve(batch.id).processing_status == "ended"
```

The bug is the string. For Message Batches, which group many Claude API requests into one job, the Ruby SDK returns statuses and types as Symbols. Comparing `processing_status` with `"ended"` never matches, however long ago the batch finished. The Symbol `:ended` is the value to compare with:

```ruby
sleep 60 until client.messages.batches.retrieve(batch.id).processing_status == :ended
```

The same rule applies when reading results: `result.type` is matched against Symbols such as `:succeeded` and `:errored`, and a content block's type against `:text`.